The Monk MCP server, which connects AI assistants to the Monk Finance Platform, has ten tools named in its Claude marketplace listing. In the order listed, they are:

- `get_customer`
- `get_invoice`
- `get_invoice_conversation`
- `list_ar_conversations`
- `list_customer_balances`
- `list_customers`
- `list_invoices`
- `list_organizations`
- `get_customer_by_stripe_id`
- `get_customer_activity`

Every name begins with either `get_` or `list_`.